EV/Revenue and EV/EBITDA are the two valuation multiples defined in the calculation reference (`calculation-standards.md`) of the pitch-deck skill, which belongs to the Pitch Agent plugin in Anthropic's anthropics/financial-services repository. EV is enterprise value, and EBITDA is earnings before interest, taxes, depreciation and amortization.

```
EV/Revenue Multiple = Enterprise Value ÷ Revenue
Implied EV = Revenue × Multiple

EV/EBITDA Multiple = Enterprise Value ÷ EBITDA
Implied EV = EBITDA × Multiple
```

The file's checklist warns that a multiple is EV divided by the metric and must not be reversed. In its example, a $436m deal on $45m revenue works out to about 9.7x.